Code with Claude 2026, Anthropic's developer conference, had limited in-person space in all three of its cities: San Francisco, London and Tokyo. Applications for seats opened on March 18, 2026. Anthropic said it would choose attendees by random drawing and would notify applicants in early April.